**While auditing configs I found Claude Haiku 3 set as our cheap backup model. It's only deprecated, so it still answers, doesn't it?**

It was retired, which goes further than deprecation. Anthropic retired Claude Haiku 3 (`claude-3-haiku-20240307`) on April 20, 2026, and announced that all requests to the model would return an error from then on. A backup path pointing at that ID fails whenever your code falls through to it. The recommended upgrade was Claude Haiku 4.5, so search your configuration for `claude-3-haiku-20240307` and move each use to that model.